**Setting up an alert for prompt cache regressions: what do I track?**

*We call Claude from Python, sometimes streaming, sometimes not.*

Track two fields in the response's `usage`. `cache_creation_input_tokens` is the number of tokens written when a new cache entry is created. `cache_read_input_tokens` is the number retrieved from the cache for that request. For a non-streaming call with the Python SDK, you can print all of the usage data:

```python
client = anthropic.Anthropic()

response = client.messages.create(
    model="claude-opus-5-6",
    max_tokens=1024,
    cache_control={"type": "ephemeral"},
    messages=[{"role": "user", "content": "Analyze the major themes in 'Pride and Prejudice'."}],
)
print(response.usage.model_dump_json())
```

When streaming, read the same fields from the `message_start` event. If both are 0, the prompt wasn't cached, likely because it's shorter than the model's minimum cacheable length.